**Q: Someone told me the Clear Street plugin has no news or market-hours tools, just account lookups. True?**

That's mistaken. The Clear Street plugin's listing in the Claude marketplace includes `get_news` and `get_market_hours` among its tools. It also names `get_clock` and two market data tools, `get_market_data_snapshot` and `get_market_data_daily_summary`. These five sit beside the account tools such as `get_account_balances`. The listing's description makes the same point in prose: Clear Street MCP offers real-time market data and finance news along with access to your Clear Street account information.